**IT wants to know what I'm changing before granting admin on my Mac**

*What does the memory store setup for a self-hosted Claude Managed Agents worker actually alter on macOS?*

Tell them it involves a directory, a config line, and a link. Because the macOS root volume is read-only, the `memory` directory is created on the writable data volume, at `/System/Volumes/Data/mnt/memory`. A line added to `/etc/synthetic.conf` then tells macOS to create `/mnt` as a symbolic link to `/System/Volumes/Data/mnt`. With that link in place, `/mnt/memory`, the parent under which the worker creates each memory store's directory, resolves to the data volume. You do need administrator rights for these steps. The feature itself is in beta on the Claude API.